How can a Python script find out which workspace its Claude API key resolves to? It can send a short Messages API request and look at the response headers. The key in `ANTHROPIC_API_KEY` should be one scoped to a single workspace, not an Admin API key. With Anthropic's Python SDK, the request goes through `with_raw_response`, and the header to fetch is `anthropic-workspace-id`:

```python
import anthropic

client = anthropic.Anthropic()

response = client.messages.with_raw_response.create(
    model="claude-opus-5-6",
    max_tokens=1024,
    messages=[{"role": "user", "content": "Hello, Claude"}],
)
print(response.headers.get("anthropic-workspace-id"))
```

The script prints an ID such as `wrkspc_01JwQvzr7rXLA5AGx3HKfFUJ`.